The minimum needed for a skill in a Claude Code plugin is a directory holding a single file with YAML frontmatter and Markdown instructions, where the frontmatter supplies both `name` and `description`. Executable code, reference documentation and output files are extras that go, when wanted, into `scripts/`, `references/` and `assets/` respectively, and together these are called bundled resources. The required file is `SKILL.md`, and this layout is the anatomy of a skill described by the skill-development skill in Anthropic's plugin-dev toolkit.